**Q: Qt or GTK for a Zoom Video SDK Linux client? Just tell me when to pick which.**

The Zoom plugin's Video SDK Linux guide, part of the anthropics/knowledge-work-plugins repository, gives three reasons for each GUI framework.

Choose Qt if you are building a cross-platform app, want modern C++ features, or want better tooling.

Choose GTK if you want a native Linux look, a lightweight app, or GNOME integration.

For example, a client whose interface should also work on Windows and Mac fits the guide's case for Qt. A small Linux desktop client meant to blend into GNOME fits its case for GTK.